**Q: I lead a security team, and a colleague mentioned that KPMG's Todd Lohr talked about an "acceleration effect" from AI. What did he mean, and over what timeframe?**

Todd Lohr, KPMG US Vice Chair and Head of Client Technology & Innovation, used the phrase in an interview that Anthropic published on November 23, 2026. It was a prediction about the next several months from that point. In his words: "As AI enables organizations to identify vulnerabilities and risks faster, AI will also become increasingly important to responding at that same speed."

His forecast links discovery to response: faster detection of weaknesses raises the importance of AI in addressing them at a matching pace. Lohr made the remark right after describing how KPMG was using Claude Mythos to look at vulnerabilities across the enterprise and then using AI to patch them quickly.